**I've been following the idea of making MCP Resources behave more like a filesystem. Does the group working on that have a chat channel somewhere?**

It does. That work belongs to the Filesystems Working Group of the Model Context Protocol (MCP), and the group's Discord channel is `#filesystems-wg`. The group aims to produce one or more Extensions Track SEPs (specification proposals) that apply filesystem semantics to Resources, covering topics such as scoped listing, server-side search, writes and typed errors. Besides `#filesystems-wg` on Discord, its charter lists a biweekly working session, with a cadence that is still provisional.